Kofi, a support lead at a software company, wants to paste a long style handbook into his agent's standing instructions and delete a blurb about the agent that is no longer accurate.

Both changes fit in one call to Update Agent in Claude Managed Agents (`POST /v1/agents/{agent_id}`, beta). The `system` parameter is the system prompt and takes up to 400,000 bytes of UTF-8 text, so the handbook has to be measured in bytes. The `description` parameter has a maximum length of 2048.

```json
{
  "system": "You are a support agent. Follow this style handbook.",
  "description": null
}
```

Either field is cleared by an empty string or by null, and either is preserved by leaving it out. A script that sends `""` for an unchanged `system` field would therefore erase the prompt.